The LinkedIn post example in the brand-voice-enforcement skill of Tribe AI's Brand Voice plugin for Claude Cowork shows a generic feature announcement rewritten for a fictional B2B SaaS company. Its annotations name four voice attributes. Data-driven means that the post opens with a statistic instead of "excited to announce". Confident refers to its specific research, 50,000 activities across 200 teams. Innovative means that it describes what is new without hype. NOT hype-driven covers the removal of "change the way sales teams work", which is replaced with measurable outcomes.